**`claude self-hosted-agent-proxy download`**

The `self-hosted-agent-proxy download` subcommand of Claude Code fetches the self-hosted Agent Proxy (public beta) onto the Linux VM where it will run. Run it in your own terminal on that VM as the proxy's account, here `agent-proxy`. Give the full path of that account's `claude` binary, and pass the path of the Agent Proxy key file with `--key-file`:

```bash
sudo -u agent-proxy -H /var/lib/agent-proxy/.local/bin/claude self-hosted-agent-proxy download --key-file /etc/agent-proxy/agent-proxy-key
```

When the VM sits behind an egress proxy, set the egress proxy settings before you run the command.